Prompt cache misses that start partway through a Claude API tool loop can come from reminders that the application adds for one turn and then strips out. Removal changes the bytes of the conversation prefix, so nothing cached beyond that spot can be read. Nine models lose more: all subsequent thinking blocks become invalid on Claude Haiku 5.5, Claude Sonnet 5.5, Claude Sonnet 5.6, Claude Opus 5.5, Claude Opus 5.6, Claude Fable 5.1, Claude Fable 5.2, Claude Mythos 5.1, and Claude Mythos 5.2. This inject-then-remove pattern is a history edit.